# Worked example: reading one Claude Academy enrollment

An administrator at a Claude Enterprise organization wants to see which Claude Academy courses members have joined. The tool is the Claude API's beta List Academy Enrollments endpoint, which is not offered to Claude Platform (Claude Console) organizations or to organizations with HIPAA readiness enabled. With an Admin API key that has the `read:academy` scope, the administrator runs this command, setting `anthropic-version` to `2026-10-21`:

```bash
curl https://api.anthropic.com/v1/organizations/academy/enrollments \
    -H 'anthropic-version: 2026-10-21' \
    -H "Authorization: Bearer $ANTHROPIC_API_KEY"
```

The `data` array of the 200 response contains this item:

```json
{
  "id": "acen_01HXYZABCDEFGH",
  "actor": {
    "email_address": "user@example.com",
    "type": "user_actor",
    "user_id": "user_01WxYzAbCdEfGhJkMnPqRsTu"
  },
  "badge_issued_at": "2026-12-08T18:04:10Z",
  "course_id": "acco_tk9do23ky8ac",
  "course_title": "Claude Code 101",
  "created_at": "2026-12-03T16:20:00Z",
  "status": {
    "type": "enrolled"
  },
  "type": "academy_enrollment",
  "updated_at": "2026-12-08T18:04:10Z"
}
```

Nine fields make up the object, and every enrollment in the array has the same nine: `id`, `type`, `actor`, `course_id`, `course_title`, `status`, `created_at`, `updated_at` and `badge_issued_at`.

Prefixes keep the two similar-looking identifiers apart. The value that starts with `acen_` identifies the enrollment, meaning one member's progress in one course. The value that starts with `acco_` identifies the course. Here enrollment `acen_01HXYZABCDEFGH` belongs to course `acco_tk9do23ky8ac`, whose current English title is "Claude Code 101". That title would be null if the course were no longer offered to the organization.

Three fields named `type` appear at different levels. The outer one, `academy_enrollment`, labels the object itself, the one inside `actor` gives the kind of actor, and the one inside `status` gives the member's progress.